**Q: I'm new to Cowork's OpenTelemetry export. What fields show up on the events regardless of type?**

Cowork's OpenTelemetry (OTel) monitoring, available on Team and Enterprise plans, attaches eight standard attributes to its events: `session.id` (a unique session identifier), `organization.id` (the organization UUID), `user.account_uuid` (the user's account UUID), `user.account_id`, `user.id`, `user.email`, `workspace.host_paths` and `terminal.type`. Four of these are account attributes: `organization.id`, `user.account_uuid`, `user.account_id` and `user.email`. Those four appear on first-party deployments only and are absent on third-party deployments. `user.email` can also be missing from a Cowork session that runs in the cloud. Event types such as `user_prompt` and `tool_result` add their own attributes to this standard set.